`client.messages().parse::<T>()` is the Rust SDK call for Claude API structured outputs, which make Claude's response follow a schema. The type named in the call derives `Deserialize` from serde and `JsonSchema` from the `schemars` crate. The SDK transforms that type's schema, sends it as `output_config.format`, and hands back the deserialized value in `parsed_output`.

```rust
use anthropic::{
    Client,
    types::messages::{MessageCreateParams, MessageParam, Model},
};
use schemars::JsonSchema;
use serde::Deserialize;

#[derive(Debug, Deserialize, JsonSchema)]
struct ContactInfo {
    name: String,
    email: String,
}

#[tokio::main]
async fn main() -> anthropic::Result<()> {
    let client = Client::from_env()?;
    let params = MessageCreateParams::builder()
        .model(Model::ClaudeOpus5_6)
        .max_tokens(1024)
        .messages([MessageParam::user("Extract: John Smith (john@example.com)")])
        .build();
    let response = client.messages().parse::<ContactInfo>(params).await?;
    println!("{:?}", response.parsed_output?);
    Ok(())
}
```